**How do the class and the lambda fit together?**

*Total beginner with Claude tools in Java. I have a `GetWeather` class with `location` and `unit` fields, plus my own `WeatherService`. What connects them?*

A `BetaRunnableTool` does. In the Claude Java SDK's beta tool runner, it pairs the input class with a lambda that executes whenever Claude calls the tool:

```java
WeatherService weatherService = new WeatherService();

BetaRunnableTool getWeather = BetaRunnableTool.of(
    GetWeather.class,
    input -> BetaToolResultBlockParam.Content.ofString(
        weatherService.currentWeather(input.location, input.unit)));
```

By the time the lambda starts, `input` is a parsed `GetWeather` instance, so its fields can be read directly. Being a lambda, it can call objects that your application already has, such as `weatherService`. Its return type is `BetaToolResultBlockParam.Content`, which is why the text from the service is wrapped in `BetaToolResultBlockParam.Content.ofString()`.